**Q: My PHP script posts a message to a Claude Managed Agents session and then connects to the event stream. I assumed the stream would replay everything from the start, but early output is missing. Why?**

The session event stream has no replay. It delivers only the events that occur after it opens, so anything the agent emits between your send and your connection never arrives on that stream. Reverse the order, a pattern called stream-first: open the stream, then send the `user.message` event. With the PHP SDK's beta Managed Agents API:

```php
$streamingClient = new GuzzleHttp\Client(['stream' => true]);

$stream = $client->beta->sessions->events->streamStream(
    $session->id,
    requestOptions: ['transporter' => $streamingClient],
);
$client->beta->sessions->events->send(
    $session->id,
    events: [
        [
            'type' => 'user.message',
            'content' => [['type' => 'text', 'text' => 'Summarize the repo README']],
        ],
    ],
);
```

Start iterating over `$stream` once the send call has been made.